An integration written during the Claude Files API beta doesn't have to be rewritten right away. Its requests still succeed, and the responses retain their beta shapes, as long as the beta header is sent. New code can call the Files API with no beta header at all, since the feature is now stable. The header in question, which you may drop whenever you choose to migrate, is `anthropic-beta: files-api-2025-04-14`.